Setting plugin options from the command line gained two routes in Claude Code 2.1.285. An MCP server bundled with a plugin as `.mcpb` can receive its own settings during installation through `<server>.<key>=<value>` passed to `claude plugin install --config`, and it then starts with no trip through `/plugin` → Configure. To see a plugin's options and which remain unset, or to store new values supplied on stdin via `--values-stdin`, the command is:

```bash
claude plugin configure <plugin>
```